Every order at a taco chain's drive-through kiosk is sent with an 800-token menu preamble. On Claude Opus 4.8 the developer padded it with filler so that it qualified for cheaper reuse. She also wants quicker replies at lunch, when other Opus 4.x jobs compete for capacity.

On Claude Opus 5 the padding can go. The prompt-cache minimum, the shortest prompt that can be cached, is 512 tokens, down from 1024 on Claude Opus 4.8, so 800 tokens is enough.

For speed, Claude Opus 5 offers fast mode, on the Claude API only. It also draws on a rate-limit bucket separate from the combined Opus 4.x pool, so the kiosk traffic no longer shares a limit with those jobs.

Its 1M context window is both the default and the maximum, with no larger size to request, and max output is 128K.